**Canva is on the supported list for Claude Enterprise's connector restriction, so every Canva connection from an outside account gets blocked, right?**

Not always. "Restrict verified-domain connectors to your enterprise" depends on the connected service sharing the account's identity during the connection process. Claude uses that identity to confirm the email domain of the account being connected, and it can then block Claude accounts outside your Enterprise from connecting an address on your verified domains.

When a service doesn't share those identity details, Claude can't evaluate the restriction, and the connection is allowed rather than blocked. This happens in a small number of cases even on supported connectors. Some Canva Education (.edu) accounts are one example: their connections proceed as normal.